**Q: After rollout, how do setting changes reach Claude Desktop on 3P? Always a new profile push?**

Only on the MDM path. For Claude Desktop on third-party (3P), the standard app with a managed configuration for third-party inference, the process depends on the delivery model:

- **Enterprise Admin Console** (hosted by Anthropic): save the change in the console. Running apps pick it up at their next check and, for most settings, ask the user to relaunch.
- **MDM profile**: export an updated profile and push it to devices.
- **Bootstrap server** (an HTTPS endpoint you operate): change the server's response. Devices pick it up at the next fetch, with no profile push.

Frequently changing settings are one reason to choose a bootstrap server over per-group MDM profiles.